For a year, a translation agency has used Claude through its Claude Console organization, which has zero data retention (ZDR) in place. The team is now moving its subtitle pipeline to Microsoft Foundry. The migration checklist has a line reading "retention: unchanged, same company, same model provider," and the developer is about to tick it.

That line is wrong. The data retention settings of a Claude Console organization don't apply to calls to Claude made through Microsoft Foundry, and this includes any kind of ZDR on that organization. For Foundry calls, Anthropic configures what it retains separately for each Azure subscription.

The checklist item should become a task: contact the agency's Anthropic account team or its Microsoft seller and ask about the retention settings of the Azure subscription that the subtitle pipeline will use.